**The archive digest for a published library item**

For a skill or plugin published to the organization library, Anthropic's Compliance API can report a hex SHA-256 digest of the archive in the form the member submitted it. Only the digest is given, and the archive's content is never included. Look for it on `org_library_submission_resolved` records from `GET /v1/compliance/activities` where `publish_completed`, the flag for finished publication, is true. No other record has it set, and code should handle an empty value even there. The field's name is `content_hash`.